Wei is writing one inventory script that reports migration progress from the cloud provider to Claude Enterprise across every operating system his company uses. It works on Macs but finds nothing on some Windows laptops.

The file he wants is `history-import-status.json`, which Claude Desktop 4.16336.0 and later write in each user's Claude data folder. The location depends on the platform and installer:

| Platform | Folder |
|---|---|
| macOS | `~/Library/Application Support/Claude/` |
| Linux | `~/.config/Claude/` |
| Windows | `%APPDATA%\Claude\` |
| Windows, Anthropic's MSIX installer | `%LOCALAPPDATA%\Packages\Claude_pzs8sxrjxfjjc\LocalCache\Roaming\Claude\` |
| Windows MSIX, where Claude moved its data out of the package | `%LOCALAPPDATA%\Claude-Data\claude_pzs8sxrjxfjjc\` |

His laptops got Claude Desktop from the MSIX installer, so the script should try both MSIX paths. When it runs as SYSTEM or root, it must look in each user's own folder.